An overall score of 0.85 is where High confidence begins for brand guidelines generated by Tribe AI's Brand Voice plugin for Claude Cowork, and that band runs up to 1.0. Scores from 0.60 through 0.84 fall in the Medium band, while scores under 0.60 count as Low. The figure being classified is the weighted average of the guideline's section scores, and the three cutoffs are the plugin's aggregate score thresholds.